**Planning our Claude API account layout. One organization for everything would be tidier. Any reason to split if only part of our traffic runs under HIPAA readiness?**

Split it. Anthropic enforces HIPAA readiness, its arrangement for handling protected health information (PHI), at the organization level. Once it is enabled, it applies to every workload in that organization, including the ones that never touch PHI. Those non-HIPAA workloads might then receive the `400` error that HIPAA enforcement produces.

The layout that avoids this uses two organizations: one with HIPAA readiness enabled for the workloads that require it, and a separate one for workloads that do not. Mixing HIPAA and non-HIPAA workloads in the same organization is not a supported setup.